Who changed a trusted OIDC issuer, and when, can be read from the issuer record itself in the Claude API (beta). The times of creation, last update and archiving appear in `created_at`, `updated_at` and `archived_at`. The responsible actor for each appears as a tagged `user_` or `svac_` ID, or null, in `created_by_actor_id`, `updated_by_actor_id` and `archived_by_actor_id`. All six fields belong to the `BetaFederationIssuer` object used in workload identity federation.